# Overheard in a design review: a travel-planning agent on Claude Managed Agents

Two engineers go over a plan for an itinerary assistant built on Claude Managed Agents (beta).

**Priya:** The fare lookup is slow. I don't want the agent silent while a traveler asks follow-up questions.

**Tom:** Async tools exist for that. Set `async_tools` when you create the session, and the agent keeps working and answering messages while the slow call runs. Our client responds to each call as its event comes in.

**Priya:** The fare service is a plain API with a key, with no MCP server in front of it.

**Tom:** Then store the key in a vault, the Managed Agents credential store, as an `environment_variable` credential. It gets substituted at egress. If we ever ran tools in a self-hosted sandbox that wouldn't fit, and we would wrap the call in a custom tool so the secret stays host-side.

**Priya:** For destination research, can we limit the web tools?

**Tom:** Both `web_search` and `web_fetch` are set on the toolset's `configs` entry. `enabled` turns a tool on or off, `allowed_domains` and `blocked_domains` restrict the sites it reaches, `user_location` localizes search, and `max_content_tokens` caps fetched content. Should the environment use `limited` networking, its `allowed_hosts` governs these tools too.

**Priya:** Last item: my draft polls for session status.

**Tom:** A webhook removes the polling. Register our endpoint in the Console and it is notified of session state changes. We verify every delivery with HMAC, and because the payload is thin, we fetch the details afterwards.